# Worked example: renaming a folder that two sessions use

Priya runs Claude Desktop 6.6395.0 on macOS 14. With that version she connected a folder named `Drafts` to two cloud sessions hosted by Anthropic, one for editing and one for summaries.

She renames the folder to `Chapters`. Because a cloud session reaches a connected folder by its location, Claude no longer finds anything at the old one.

Priya asks the editing session to continue, then minimizes the Claude Desktop window. Claude runs a shell command, which is what normally brings up the prompt to keep a folder connected, but nothing appears because the window is minimized. An open prompt about another folder would have blocked it too. Claude Desktop tries again the next time Claude needs the folder, after a minute or more.

A few minutes later, with the window restored, Claude needs the folder again and the prompt appears. It shows the location ending in `Chapters` first and the one ending in `Drafts` second. Priya checks both, recognizes her own rename, and clicks **Keep connected**.

The editing session can now read and modify files in `Chapters` and run commands that access it. Two things did not transfer. Permission to delete files did not carry over to the new location. The summaries session was also left unchanged, so it asks separately.

If her organization hosted sessions on its own servers, she would need a newer Claude Desktop version, and the prompt would appear when Claude couldn't list, read, or save files in the folder.